A solutions architect must sketch, for a planning meeting, how Claude could find the right lease among dozens and answer a question about it. Summary Indexed Documents, a document-level approach to Retrieval-Augmented Generation (RAG) from the Claude Cookbook guide "Summarization with Claude" (August 7, 2024), supplies the outline in five steps:

1. Document summarization: generate a concise summary of each document in the corpus.
2. Context window optimization: ensure that all summaries fit within the language model's context window.
3. Relevancy scoring: ask a model to rank each summary's relevance to the query.
4. Reranking, which is optional: refine and compress the top-K results, meaning the K highest-ranked ones.
5. Answer the query.

The guide's Python example generates the summaries with `claude-sonnet-5-5` and uses Haiku as a cheaper, faster model for ranking, with `top_k` defaulting to 3.